**The cached server-managed settings file: edits and deletion**

The cached settings file is Claude Code's local copy of server-managed settings, the configuration that a Teams or Enterprise organization delivers from Anthropic's servers. If a user edits this file, the tampered version can apply at startup, apart from the values that Claude Code withholds until the server confirms the payload. If a user deletes the file, Claude Code follows its first-launch behavior.